**Three jobs at once: whose output is this?**

With several slow calls in progress together, Claude has to match each piece of output to the call that produced it. Repeating a job ID in every late result, meaning the output your application sends once work is ready, can help with that. The same ID is what Claude would pass to a tool of yours that cancels work. Introduce it early, along with a note that the work is still running, in the `content` of the call's running result (`"status": "running"`). This applies to async tools on the Claude API, on models that support them.